**One set of review rules for six repositories**

Marta maintains six internal repositories, and each one runs a small agent built on the Claude Agent SDK. She has been copying the same review instructions and helper files into every project by hand, and the copies have started to drift apart.

A plugin fits this problem. Plugins extend Claude Code with custom functionality, and they are made to be shared across projects. The Claude Agent SDK can load them programmatically from local directories, which adds their capabilities to an agent session. Marta moves her shared material into one plugin directory, and each agent names that directory in its `plugins` option. In TypeScript:

```typescript
import { query } from "@anthropic-ai/claude-agent-sdk";

for await (const message of query({
  prompt: "Hello",
  options: { plugins: [{ type: "local", path: "/home/user/plugins/my-plugin" }] }
})) {
  // the plugin's capabilities are available in this session
}
```